**How an MCP server answers a request with no valid token**

A client that arrives without a valid access token gets status `401 Unauthorized` from an MCP server protected by OAuth over HTTP. The response should tell it which scopes the resource needs, and can give the URL of the server's Protected Resource Metadata document (RFC 9728). In Model Context Protocol (MCP) version 2026-07-28, both values travel in the `WWW-Authenticate` header, as `scope` and `resource_metadata`:

```http
WWW-Authenticate: Bearer resource_metadata="https://your-server.com/.well-known/oauth-protected-resource/mcp", scope="mcp:tools"
```